# Troubleshooting commands and tools in a Claude Code mod

These entries cover JavaScript mods that register commands with `$.command.register` and tools with `$.tool.register` in a `session.start` hook.

**A command is missing, and so is everything registered after it.**
Check for a name clash. Registering a name that a built-in command owns throws, with a message such as `"/focus" refused: it is the built-in /focus`. Claude Code skips a hook that throws, so the remaining lines of `session.start`, including any tool registration, never run. Type `/` in a session to see the built-in names and pick a free one. Put command registration last in the hook, or surround it with `try` and `catch`.

**The `tool.call` hook doesn't handle the tool's calls.**
Compare the matcher with the full tool name, which joins `mcp__`, the plugin name, two underscores and the registered name. For `ticket` in the plugin `my-mod`, write `on('tool.call', { tool: 'mcp__my-mod__ticket' }, ...)`.

**Claude overlooks a registered tool.**
MCP tool search may have deferred it. A deferred tool's name is visible to Claude, but its description stays unseen until Claude searches for it. Setting `isDeferred: false` in the registration loads the full tool upfront so that Claude considers it each turn. Versions before Claude Code v2.1.293 ignore this field.

**Claude can read command text meant only for display.**
The `command.run` hook must return `{ text, isTextDisplayOnly: true }` without calling `next`, and the registration must leave off `immediate`, the option that lets a command run while Claude works. On versions before v2.1.326, Claude can read the text even when both conditions are met.